**Worked Example: Checking Two Queries Against the `sql-queries` Rules**

The `sql-queries` skill, part of the Data Analyst plugin in anthropics/knowledge-work-plugins, contains sample queries that obey its own debugging rules. The first is the body of a common table expression (CTE, a named subquery introduced by `WITH`) called `user_metrics`, which reads from an earlier CTE named `base_users`:

```sql
SELECT
    u.user_id,
    u.plan_type,
    COUNT(DISTINCT e.session_id) as session_count,
    SUM(e.revenue) as total_revenue
FROM base_users u
LEFT JOIN events e ON u.user_id = e.user_id
GROUP BY u.user_id, u.plan_type
```

Start with the join. Both sides have a `user_id` column, so a bare `user_id` would be ambiguous. Every column carries the alias `u` or `e`, which satisfies the skill's rule that column names in JOINs are always qualified with a table alias.

Next, compare the SELECT list with the last line. `session_count` and `total_revenue` come from the aggregates `COUNT` and `SUM`. The other two columns, `u.user_id` and `u.plan_type`, are not aggregated, and both are listed in GROUP BY. That matches the skill's requirement that all non-aggregated columns be in the GROUP BY clause. The skill attaches one exception to this rule: BigQuery allows grouping by alias.

The second sample is one line from the skill's funnel analysis query, which computes a conversion percentage:

```sql
ROUND(100.0 * SUM(step_2_start) / NULLIF(SUM(step_1_view), 0), 1) as view_to_start_pct
```

If no user had a page view, `SUM(step_1_view)` would be zero. The denominator is therefore wrapped in the pattern `NULLIF(denominator, 0)`, which the skill recommends against division by zero. It names a dialect-specific safe division function as the alternative remedy.